**Decision guide: does Automations.app's Cafe24 sales and conversion plugin fit a shop?**

A merchant weighing the Claude marketplace plugin "카페24 매출·전환율 개선 스킬 - Automations.app" (Cafe24 sales and conversion rate improvement skills) can compare its listing against four questions.

**Is the store a Cafe24 mall?** The listing aims the plugin at Cafe24 (카페24) online shopping malls and says its goal is better sales and a better conversion rate, the proportion of visitors who go on to buy or complete another intended action.

**Does Korean suit the people doing the work?** The plugin consists of 10 skills, and the listing describes them as Korean-language skills.

**Is the problem in an area the skills examine?** According to the listing, the checks reach across several parts of a shop. A merchant concerned with the catalog will find product options and inventory named. One concerned with ordering and payment will find order forms, shipping, Naver Pay (네이버페이) and coupons. Pop-ups, application forms and email are also covered, along with overseas malls and conversion measurement. A shop owner unsure whether conversions are being tracked properly, for example, has a concern that matches the last of these items.

**Where does Poptin come in?** The listing states that Poptin (팝틴) is offered as an option, and that it is brought up only in cases where it is needed.

For anyone checking where the plugin comes from, the marketplace entry credits Automations.app as its maker and marks it "Anthropic verified".